Attaching a skill in Claude Managed Agents (beta) has two costs. First, each skill, a filesystem-based resource of domain expertise, adds instructions and metadata that help the model use it, and these occupy a modest part of the session's context window. Second, the session's sandbox takes longer to start as more skills are mounted. An agent should therefore receive only the skills its task needs.